**Getting a 400 when adding a service account to an old workspace. Why?**

Check whether that workspace has been archived. The Claude API's Add Workspace To Service Account endpoint, `POST /v1/organizations/service_accounts/{service_account_id}/workspaces`, returns HTTP 400 when the `workspace_id` in the body points to an archived workspace. Archiving matters on the other side as well: an archived service account cannot be added to a workspace, and the request is rejected. So when this call fails, look at the state of both the workspace named in the body and the service account named in the path, because neither one may be archived.